**A single "location" line in the team wiki**

A new hire on a pet-adoption app is updating the wiki page about the team's Claude setup. It has one line labeled "location," and she cannot tell whether it describes where the model does its computing or where data is kept.

On Claude Platform those are different questions, and data residency has a separate control for each:

- Inference geo controls where model inference runs. Inference is the model processing a request.
- Workspace geo controls where data is stored at rest, meaning while it sits in storage.

Because there are two controls, one line cannot describe the setup fully. She replaces it with two entries, one for inference geo and one for workspace geo, so that a teammate who asks where requests are processed and one who asks where data is stored each find the right answer.